**`from openai import OpenAI`: a complete Claude example in Python**

The `openai` Python package can call Claude through the OpenAI SDK compatibility layer once its client gets the Claude API base URL and a Developer API key. This script reads the key from the `ANTHROPIC_API_KEY` environment variable, sends a system message and a user message to `claude-opus-5-6`, and prints the reply.

```python
import os

from openai import OpenAI

client = OpenAI(
    api_key=os.environ.get("ANTHROPIC_API_KEY"),
    base_url="https://api.anthropic.com/v1/",
)

response = client.chat.completions.create(
    model="claude-opus-5-6",
    messages=[
        {"role": "system", "content": "You are a helpful assistant."},
        {"role": "user", "content": "Who are you?"},
    ],
)

print(response.choices[0].message.content)
```